Writing 1 million tokens into the prompt cache for one hour costs $20, writing them for five minutes costs $12.50, and reading them back costs $0.25 each time. That read price is 2.5% of a $10 base input rate per million tokens. This set of numbers is the prompt caching price list for Claude Fable 5.1. Other Claude models can charge a different share of their input price for cache reads.